**Q: How much time does T-Mobile's MIRA save, and on what kind of problem?**

A: For straightforward API failures, MIRA cut the time needed to find the root cause by more than half, according to Anthropic's December 17, 2026 article. MIRA is T-Mobile's Claude-powered system for investigating customer issues, and the figure was stated for that class of failure specifically. The article also described a second benefit. Some issues affect only a small number of people and can be particularly difficult to track down. By reducing the time and effort an investigation requires, MIRA helps engineers address more issues, including ones that might otherwise be hard to prioritize or diagnose.